**A refusal in the logs despite a backup model**

An on-call engineer sees `stop_reason` set to `refusal` in a Claude API service that was supposed to hand declined requests to another model. Five questions, asked in order of likelihood, narrow it down:

1. Did all of the models decline?
2. Is this a category that server-side fallback never retries?
3. Did `"default"` routing lack a recommended model?
4. Was the fallback model unable to run?
5. Did the request skip fallback?

After the response points to one of these, the engineer can resend to a different model when the category permits it. The feature being diagnosed is fallback.